**An Anthropic contact asked whether our offering is "promptable." Doesn't every product built on Claude send prompts?**

The term describes what your customers can do, not whether your code sends prompts. On Claude Platform, your own customers are called "end customers." An offering is promptable when those end customers can give Claude open-ended instructions and get open-ended output back. It is non-promptable when it reliably limits one side or both: the instructions going in, the output coming out, or the two together.

A coding assistant where people request anything and receive Claude's code is promptable. A fraud check also runs on Claude, but shoppers just make a purchase and see "approved" or "declined," so it is non-promptable.